**Can someone paste a complete example config for tool-result clearing? Claude API, Python.**

This setup starts clearing once input passes 30,000 tokens, preserves the four most recent tool results, and removes at least 10,000 tokens per firing:

```python
betas=["context-management-2025-06-27"],
context_management={
    "edits": [
        {
            "type": "clear_tool_uses_20250919",
            "trigger": {"type": "input_tokens", "value": 30_000},
            "keep": {"type": "tool_uses", "value": 4},
            "clear_at_least": {"type": "input_tokens", "value": 10_000},
        }
    ]
},
```

Each setting is an object with a `type` and a `value`. `trigger` and `clear_at_least` count `input_tokens`, while `keep` counts `tool_uses`. The feature is in beta, so the request needs `context-management-2025-06-27` in `betas`. Treat the numbers as a starting point and test other values on your own agent, since good settings depend on how large its tool results are and how often it revisits them.